The SDK tool runner is the alternative to a manual tool-use loop in the Anthropic Java SDK. It handles two jobs: running the application's tools and sending their results back to Claude. A manual loop does that work in application code, by checking the stop reason, executing each requested tool, building tool results and calling the Claude API again. The runner suits a developer who needs no custom control over how tools are executed.